A request body for `POST /v1/sessions/{session_id}/resources/{resource_id}` (Update Session Resource, in the Claude API's Managed Agents beta) holds one value: the replacement token. It must be present, cannot be empty, and can run up to 4096 characters. At present, rotation applies to `github_repository` resources alone. The string field that carries this token is `authorization_token`.